**I'm new to all this and was told we need a finished CLAUDE.md before we can write our first skill. True? And what should the first one cover?**

It isn't true. Anthropic's AI-native SDLC playbook says a CLAUDE.md helps, since it keeps the agent's working knowledge in the repo, but a skill does not depend on it. The infrastructure you do need is one policy that has a named owner and a written source of truth. For the subject, choose a single piece of knowledge that is enforced inconsistently today. The playbook suggests a security standard, an API design convention or a brand rule. An engineer then writes the skill from the policy owner's source of truth, with Claude helping.